**`error.code` on `/v1/chat/completions`**

`error.code` in a `/v1/chat/completions` refusal under linked billing (Claude Platform OAuth, beta) contains the error type, for example `billing_error`. It never holds a linked billing code like `user_profile_not_billable`, because this endpoint doesn't send one. Here `error.type` reads `invalid_request_error`, and the request ID is in the `x-request-id` header. Use the HTTP status together with `error.code` for matching. The two `402` errors resemble each other on this endpoint, as do the `403` errors, so work through every cause that fits. A `401` for an access token is an exception and uses the `/v1/messages` form.